**Got a 200, but the service account is still in the default workspace**

*So this is odd. I called the Claude API to delete a service account from our default workspace, got a clean 200 back, and it's still a member. Is this a bug?*

That is the expected behavior. When the Delete Service Account Workspace Member endpoint (`DELETE /v1/organizations/workspaces/{workspace_id}/service_accounts/{service_account_id}`) targets a service account's implicit membership in the default workspace, it answers 200 but does nothing, and the membership persists.

For that reason, a 200 from this endpoint isn't always proof that the service account has left the workspace. The response body doesn't settle it either, because its `service_account_id` and `workspace_id` are simply the IDs named in your request.